A junior engineer on a weather-app team proposes a cleanup helper. Their Claude Fable 5.1 coding agent sends a reminder to batch tool calls after each set of results, and his helper would move the single existing reminder to the end of the history instead of letting duplicates pile up.

The helper should be rejected. These reminders are turn-scoped system messages (`role: "system"`, `clear_at: "next_user_message"`, beta header `mid-conversation-system-clear-at-2026-08-21`), and the correct pattern is to append a new copy every turn while older copies stay exactly where and as they are. Removing or rewording an old copy counts as editing earlier turns, which invalidates the thinking blocks that followed it. The duplicates are harmless: after a later user message exists, the Claude API clears them, so Claude Fable 5.1 does not see them and they cost no input tokens.